Porting a school lunch planner from TypeScript to Ruby exposes something odd. The old version ran quietly with a field that mapped weekday names to meals. The new one raises an error on the same design.

The Claude SDKs differ in how they treat a map, dictionary or record type in a structured outputs schema. Such a type lists no keys, while structured outputs let Claude return only listed keys, since `additionalProperties` must be `false`. The Ruby and Java SDKs respond by raising an error. The TypeScript and Python SDKs send a `z.record()` or `dict` field as an object with empty `properties`, which the Claude API accepts but which can only come back as `{}`. The old version was therefore getting no meals in that field.

In Ruby, the developer should list each weekday as a field. When keys aren't known in advance, an array of `key` and `value` items works.